# Runbook: launching the on-call triage session

This runbook covers an illustrative TypeScript job that opens a Claude Managed Agents (beta) session whenever a build breaks. The SDK supplies the `managed-agents-2026-04-01` header.

```typescript
await client.beta.sessions.create({
  agent: { type: "agent", id: "agent_abc123", version: 4 },
  environment_id: "env_abc123",
  title: "Broken build triage",
  async_tools: { type: "enabled" },
  vault_ids: ["vlt_abc123"],
  resources: [{
    type: "github_repository",
    url: "https://github.com/owner/repo",
    authorization_token: "ghp_...",
    mount_path: "/workspace/repo",
    checkout: { type: "branch", name: "main" },
  }],
  initial_events: [{
    type: "user.message",
    content: [{ type: "text", text: "Find out why the build fails." }],
  }],
  budget: { type: "limit", max_list_cost: { amount: "2500", currency: "USD" } },
  metadata: { trigger: "ci" },
});
```

**To follow new agent versions:** replace the `agent` object with the string `"agent_abc123"`. The string selects the latest version, whereas the object above names version 4.

**To change the spending cap:** edit `amount`, remembering that it is a string of cents. The current `"2500"` is $25, and $40 would be `"4000"`. Do not drop `budget` with a plan to add it afterward, because it can be changed or removed later but never added.

**To target another repository:** update `url` and `authorization_token`, both of which are required. You may delete `mount_path`, in which case the path becomes `/workspace/<repo-name>`.

**To supply MCP authentication or environment variables:** list the vault in `vault_ids`, an optional array of vault IDs.

**To reword the task:** edit the text in `initial_events`. The array allows up to 50 events of type `user.message` or `user.define_outcome`, and a `system.message` is not accepted there. The `title` and `metadata` values can be changed freely per run.